Luca, a freelance consultant, wrote a script that reopens connector requests for one client, and now two other clients want it. One is a startup that works through Claude Console. The other is a Claude Enterprise organization that has HIPAA readiness enabled. He needs to know where the script can run.

The script calls the Delete Connector Request Block endpoint, which removes an organization's block on one directory connector so that members can ask for it again. That endpoint is part of the Connectors API, which is in beta and available to Claude Enterprise organizations only.

Neither new client qualifies. The Connectors API is not available to Claude Platform (Claude Console) organizations, which rules out the startup. It is also unavailable to organizations with HIPAA readiness enabled, which rules out the second client despite its Enterprise plan. Luca's script fits Claude Enterprise organizations without HIPAA readiness enabled.